**We have a web endpoint that calls Claude through the C# SDK, and I want it to give up after a time I choose. Does the option take seconds, milliseconds, or something else?**

It takes a `TimeSpan`, so the unit is explicit in your code. The option in the Anthropic C# SDK is called `Timeout`. To apply it to every request that a client sends, set it at construction:

```csharp
using System;
using Anthropic;

AnthropicClient client = new() { Timeout = TimeSpan.FromSeconds(42) };
```

If only that endpoint's call needs the limit, pass it through `WithOptions`, which doesn't affect the original client:

```csharp
var message = await client
    .WithOptions(options => options with { Timeout = TimeSpan.FromSeconds(42) })
    .Messages.Create(parameters);
```

In this snippet, `parameters` is your `MessageCreateParams`. Keep in mind that timeouts are among the errors the SDK retries, up to two times by default.